The Cost Breakdown Raw Transactions report in TRES Finance is essential, according to the TRES Finance report catalog, when auditors ask "which specific lot was sold". The catalog lists four uses for it: FIFO/LIFO (first-in-first-out or last-in-first-out) verification by checking lot purchase order, tax-lot tracing to see which acquisitions were consumed, cross-wallet lot tracking, and auditor requests for the full acquisition-to-disposal chain.